The organization's catalog is where a plugin lands after an admin uploads its archive for Claude Tag in organization settings. A plugin is a package of one or more skills, the instructions Claude follows for a tool or process. Being in the catalog doesn't connect the plugin to anything: at that point it is attached nowhere. Claude can't use its skills in channels until an admin takes the separate step of attaching it.